Which response field feeds the next request depends on what a client is listing from the Claude Platform Compliance API. For directory, project, or session data, the previous response supplies `next_page`, and that opaque token goes into the `page` parameter. For the Activity Feed, chats, and chat messages, the previous page supplies `first_id` and `last_id`, and the request sends one of those values through `after_id` or `before_id`. An exporter that covers both groups of endpoints needs both paging styles.